**Which setting in the message box makes Claude check with me before each Gmail change? I mostly use my phone.**

Look for **Permission mode** and select **Manual**. The label can also read **Manually approve**; both are the same choice. In Claude for iOS and Android, select **+** to find the setting. Not every message box has it.

Check it before you ask for a change like sending or trashing an email, because new conversations can start in **Auto** instead. In **Auto**, Claude can use a Gmail connector tool marked **Needs approval** without asking, unless an automated check flags the action as risky.